**Changing effort for backgrounded Claude Code sessions by editing settings**

An edit to the effort saved in `settings.json` can reach Claude Code sessions that you background with `/bg` or `←`, including when their processes are restarted later. This works because the settings are reread at each process start. The condition is where the session's effort came from: it must have been taken from settings, since the rereading doesn't cover an effort chosen with `--effort` or `/effort`. The values to edit are the `effortLevel` key or a `modelSettings` entry.